**Does the GitLab Plugin for Claude Code Fit Your Setup? A Decision Guide**

A team weighing the GitLab plugin from the Claude plugin marketplace can work through four questions.

**Where is your GitLab hosted?** Either answer is compatible. Projects on GitLab.com are supported, and so are projects on a self-managed GitLab instance, which is one that an organization operates itself.

**How does the plugin reach GitLab?** It relies on GitLab's official MCP (Model Context Protocol) API. The plugin's marketplace listing presents this as providing reliable, native access to the platform.

**Is the work you do covered?** Compare your routine tasks with the key capabilities in the listing, and with its example prompts where one matches:

| Listed capability | Example prompt from the listing |
|---|---|
| Browsing and managing Git repositories | "list recent commits on the main branch" |
| Creating and reviewing merge requests | "show me open merge requests in my project" |
| Viewing pipeline status and job logs | "what's the status of the latest pipeline" |
| Managing project issues and milestones | "create an issue for the authentication bug" |
| Working with project wikis | No example prompt is given |

Merge requests are proposals to merge code changes into a branch, and pipelines are a project's automated job sequences.

**What has to happen before first use?** Two things are required: the plugin must be installed, and the user must authenticate with a GitLab account. After that, requests about GitLab projects can be phrased in natural language, as the prompts in the table show.